An end customer reports that your enrollment link opened Anthropic's Verification Portal but wouldn't let them link their user profile. Their role is the thing to check, since linking is limited to an admin or owner of the Anthropic organization. Two remedies exist: the person switches to an organization where they have one of those roles, or an admin or owner of their organization opens the link instead. The portal flags this situation with **Admin access needed**. Sending the link to an admin or owner from the start avoids it.